`/create-viz` is the command that invokes the chart-making skill of the Data Analyst plugin in Anthropic's knowledge-work-plugins repository. It takes a data source first, followed by a chart type and any additional instructions:

```
/create-viz <data source> [chart type] [additional instructions]
```

The arguments can be written as an ordinary request. One example given for the skill names a table to query and asks for a heatmap:

```
/create-viz Query the orders table and create a heatmap of order volume by day-of-week and hour
```